**Q: Claude Fable 5 gets my tasks right, but pairing with it feels sluggish. What should I change?**

Lower the effort setting, which is the main control over the balance of intelligence, latency and cost on Claude Fable 5. Two situations call for a reduction. The first is a task that completes successfully but takes longer than it needs to. The second is wanting a quicker, more interactive working style, which is what you describe. If you are at `xhigh`, try `high`, the default recommendation for most tasks. If you are at `high` and the work is routine, `medium` or `low` is appropriate. Claude Fable 5 still performs well at lower effort.